**Elicitation hooks and URL-mode requests**

A Claude Code Elicitation hook runs when an MCP server requests user input, including URL-mode requests, which carry `"mode": "url"` and a `url` and are used for browser-based authentication. Returning `accept` for such a request has a side effect to keep in mind. The hook's answer skips the dialog, so the URL never opens.